**Ways to integrate the customer and agent sides of Zoom co-browsing**

Adding Zoom co-browsing to a customer-facing website can be done through a CDN or through npm. Setting up the agent portal also has two routes, an iframe or npm. Working examples of all these Zoom Cobrowse SDK options are found in the Customer Integration and Agent Integration guides of the `zoom-cobrowse-sdk` skill, which is included in the partner-built Zoom plugin in the anthropics/knowledge-work-plugins repository on GitHub.